**When one answer leads to another question in an MCP tool call**

A user resolving an Azure DevOps bug picks "Duplicate", and a custom rule now demands the ID of the original work item. The MCP server couldn't have known this before the first answer, so it asks again in its reply to the retried call. The call sent as id 1 draws the first question, id 2 draws the second, and id 3 completes the update. Model Context Protocol SEP-2322 (created 2026-02-03, Final, with the current specification authoritative) allows these multiple elicitation rounds through successive `input_required` results.

```json
"inputRequests": {
  "duplicate_of": {
    "method": "elicitation/create",
    "params": {
      "message": "Since this is a duplicate, which work item is the original?",
      "requestedSchema": {
        "type": "object",
        "properties": {
          "duplicateOfId": {
            "type": "number",
            "description": "Work item ID of the original bug"
          }
        },
        "required": ["duplicateOfId"]
      }
    }
  }
}
```